At a regional bike-rental company, a developer called Ingrid answers staff questions by exporting booking records from the reservation service and pasting them into Claude. The exports are stale within an hour, and she repeats the chore several times a day. She wants Claude linked to the service itself.

Building her own MCP server is the fitting route. MCP is an open standard, and a developer can connect Claude to outside services by building an MCP server of their own. In Ingrid's case the outside service is the reservation system, and the server she builds is what connects Claude to it. Claude Academy teaches this in "Build with Claude", its collection on Claude Code, the Claude API, and agents. She can find the MCP server material at https://academy.claude.com/collections/build-with-claude.